Per-message effort on the Claude API is requested with two pieces: a system message and a beta header. Effort is the setting whose levels trade cost against quality. The per-message feature has rules for where the system message must go, when a change takes effect and how long it holds. It also has its own errors and restrictions, and it works on a defined set of supported platforms and models.